Seventy-one functions for market risk, ranging from value at risk (VaR) and Expected Shortfall (ES) through stress, Greeks and profit-and-loss (P&L) attribution to backtesting, GARCH and FRTB SA/IMA, are offered together in a single plugin in the Claude marketplace. That plugin, listed on claude.com, is called Pyvar Market Risk.